The Schedule of Activities (SoA), Section 1.3 in protocols from the clinical-trial-protocol skill in Anthropic's anthropics/healthcare repository, is a table specified at 15 columns and 20 rows. The skill lists its columns as Procedures, Screening (Day -28 to -1), Baseline/V1 (Day 1), Treatment Visits (V2-N with timing ± windows) and Follow-up Visits (± windows). Claude generates it during the skill's Step 2 subskill.